**Plus two, minus one: adapting a Claude Sonnet 4.5 plan for Claude Sonnet 5.6**

Take the steps for moving from Claude Sonnet 4.5 to Claude Sonnet 5.6 and cross out the replacement of `output_format`. Then write in two new tasks: bring the text editor and code execution tools up to date, and make the response code deal with the context window stop reason. The list that results is the one for projects whose starting model is Claude Sonnet 4, the older of the two.